**Q: Can I run AnythingMCP on my own servers? Also curious where it's hosted and where it comes from.**

You can run it yourself. AnythingMCP, the Claude marketplace plugin that turns business APIs into tools Claude can use, is available in two forms: self-hosted under the AGPL license, or as a cloud service. On location, its marketplace listing describes it as EU-hosted in Frankfurt and as GDPR-ready; both descriptions are the listing's own claims. The listing also says that AnythingMCP was built in Freiburg, Germany. Frankfurt is thus the stated hosting location and Freiburg the place of development.